Hana runs internal tooling at a logistics firm. After rolling out several add-ons for Claude, she wants to know who installed them on Tuesday and which teams actually ran them.

Her answer comes from `AnalyticsPluginActivity` in the Claude organization Analytics API, an object holding per-plugin install and invocation activity for a given day. A grouping parameter splits the rows:

- `group_by[]=user_id` makes each row one (plugin, user) cut.
- `group_by[]=rbac_group_id` makes each row one (plugin, group) cut.
- `group_by[]=product` makes each row one (plugin, product) cut.

The flat `user_id`, `rbac_group_id` or `product` key on the row carries the cut, and the counts are scoped to it. When Hana groups by `rbac_group_id`, a row's counts therefore describe that one group's activity with that one plugin, and not the whole organization's.